A physics lab shares analysis code between Linux workstations and MacBooks. Tomasz, a postdoc, wants Claude Code to write only into an output folder and to be unable to read a folder of another group's raw runs. His current fix is changing file permissions by hand before each session.

Sandbox-runtime, Anthropic's tool for OS-level isolation without containers, handles this by path. It applies a write allowlist, naming where writes are permitted, and a read deny list, naming what can't be read. Enforcement uses operating-system primitives: `bubblewrap` on Linux and `sandbox-exec` on macOS, so both kinds of lab machine are covered. Configuration consists of JSON-based lists of domains and filesystem paths. Tomasz adds the output folder to the write allowlist and puts the raw-data folder on the read deny list.